# Triage guide: 400s that JSON validation will not catch

A 400 `invalid_request_error` from the Claude API usually means a malformed request. In the three cases below the JSON is well formed, and the cause is the account, a model pairing or the conversation's past.

**1. Does every request to the model fail?** Suspect data retention. Fable 5/5.1/5.2 and Mythos 5/5.1/5.2 refuse all traffic from an organization or workspace that retains data for under 30 days, zero data retention (ZDR) included. The message is "In order to access this model, your organization or workspace must have data retention enabled." ZDR needs express authorization from Anthropic. Claude Opus 5.6 returns the identical error unless Anthropic has authorized ZDR for the organization's use of that model, and on a cloud platform someone may need to turn 30-day retention on. Rule this cause out for Claude Opus 5.5 and Claude Sonnet 5.6, which do not require it.

**2. Does it fail only with the advisor tool attached?** Compare the two models. A Claude Sonnet 5.5 executor (the model running the request) cannot be paired with an advisor `model` of Claude Sonnet 5, Sonnet 4.6, Claude Opus 4.6, Claude Opus 4.7 or Claude Opus 4.8.

**3. Does it fail after the history was edited?** Thinking blocks from Claude Sonnet 5.5 are subject to the history-editing check for preserved thinking. Its error contains ``Invalid `signature` in `thinking` block. The block is bound to a different conversation.`` and means that the system prompt, the tool list or an earlier message changed since the block was produced. When `prefix_mismatch_behavior` is unset, Claude Sonnet 5.5 might return the 400 or might not, so a passing test proves little. Its parent field, `block_binding`, is valid on this model only while thinking is on.